**Who recovers from the halt, the client or the server?**

Recovery depends on whether async tools are in use. With them, the Claude Managed Agents server (beta) retries the affected tool call. Otherwise the thread stops, a `session.error` mentioning a rate limit in its message lands on that thread's own stream, and the client should let a minute pass before asking the agent to go on. The trigger in both cases is the server's limit on what all of the organization's sessions do per minute.